AZERTY and other keyboard layouts that rearrange Latin letters are matched in Claude Code keybindings by the letter that a key types. The binding `ctrl+a` fires when the user holds Ctrl and presses the key labeled A on that layout. This differs from non-Latin layouts such as Cyrillic, where Claude Code uses the key's US-layout position if the terminal uses the Kitty keyboard protocol and reports that position.